A backend developer at a Claude Enterprise organization keeps getting `404` when he asks the Claude API for details of an MCP server that a colleague added yesterday. He has copied the ID three times and starts to suspect the URL is wrong.

His request lacks the beta header. The Get Connector endpoint, `GET /v1/organizations/connectors/{connector_id}`, requires `anthropic-beta: ce-connectors-2026-09-16` on every request, and a request without it returns `404`, exactly as if the endpoint did not exist. The fix is one line:

```bash
curl https://api.anthropic.com/v1/organizations/connectors/$CONNECTOR_ID \
    -H 'anthropic-version: 2026-10-21' \
    -H 'anthropic-beta: ce-connectors-2026-09-16' \
    -H "Authorization: Bearer $ANTHROPIC_API_KEY"
```

A `404` with the header in place has other possible causes, such as a connector that the organization has removed. The Connectors API is in beta for Claude Enterprise organizations only, and excludes Claude Platform (Claude Console) organizations and those with HIPAA readiness enabled.